Every response in the Anthropic Rust SDK has a type, so what happens if the data that comes back doesn't fit it? The call fails, but the response can still be read one field at a time, for instance to print the message ID next to the error. The beta SDK reports the mismatch as `CallError::Decode`, and that error's `unvalidated::<Message>()` method opens the response.

```rust
match client.messages().create(params).await {
    Ok(message) => println!("{}", message.id),
    Err(CallError::Decode(error)) => {
        eprintln!("{error}");
        if let Some(message) = error.unvalidated::<Message>() {
            println!("{}", message.id()?);
        }
    }
    Err(error) => return Err(error.into()),
}
```